**Q: How do I control which geographies a Claude API Workspace is allowed to run inference in?**

Set `data_residency.allowed_inference_geos` with Update Workspace, the beta organization API call `POST /v1/organizations/workspaces/{workspace_id}`. The `data_residency` parameter is the Workspace's data residency configuration, and `allowed_inference_geos` states which inference geo values are permitted. It takes one of two forms. The first is an array of specific geos, chosen from `"global"` and `"us"`:

```json
{"data_residency": {"allowed_inference_geos": ["us"], "default_inference_geo": "us"}}
```

The second is the bare string `"unrestricted"`, which allows all geos:

```json
{"data_residency": {"allowed_inference_geos": "unrestricted"}}
```

Note that `"unrestricted"` replaces the array and is not an item inside it. When you use an array, `default_inference_geo` must be one of its members.